**Showing Claude a reasoning format by demonstration**

To show Claude how to reason toward a SQL query, a prompt can include finished demonstrations rather than only an instruction. A demonstration starts with the natural language question in `<query>` tags, continues with numbered reasoning steps in `<thought_process>` tags, and ends with the answer in `<sql>` tags. An `<example>` tag encloses each demonstration, and an outer `<examples>` tag encloses the set. This is the structure of the two few-shot examples in `generate_prompt_with_cot(schema, query)`, the Python chain-of-thought prompt function from the Claude Cookbook's Text to SQL guide, published September 23, 2024.